**Q: A colleague says HIPAA was set up on our Claude Enterprise org a while ago, but nobody's certain. How can we confirm it?**

Check the HIPAA Compliance section of your Claude organization settings, found under Data and privacy. A checkmark there confirms that your Enterprise organization has been configured to process protected health information (PHI) through Claude in accordance with HIPAA. No checkmark means HIPAA isn't enabled, whatever anyone remembers. Even with the checkmark showing, don't conclude that Claude Code or Cowork falls under your Business Associate Agreement. The Primary Owner must separately apply the HIPAA configuration to their local modes: Claude Code in the terminal and Claude Desktop's Code tab, and Cowork in Claude Desktop.